**Q: I'm new to the Zoom Video SDK on Linux and just learned there's no built-in rendering. What can I draw the video with, and what do I have to implement?**

Linux has no Canvas API, so you receive raw YUV420 frames and render them yourself. Among the options in the Zoom plugin's Video SDK Linux guide are Qt, which it labels recommended for cross-platform work, GTK with Cairo, and SDL2, which it labels lightweight.

Whichever toolkit you choose, the guide's example renderers share a shape. Each implements `IZoomVideoSDKRawDataPipeDelegate` and overrides two callbacks:

```cpp
void onRawDataFrameReceived(YUVRawDataI420* data) override
void onRawDataStatusChanged(RawDataStatus status) override
```

The first receives each frame and holds the rendering work. In the Qt, GTK and SDL2 examples the second has an empty body.